A quality-improvement coordinator has finished an extraction run and is about to drag the results folder onto the team drive out of habit. The README for clinical-note-extract, a skill in Anthropic's experimental Claude for Healthcare plugin, advises otherwise. The `records.json` output carries whatever PHI (protected health information) was in the notes that went in. Each run's files live in a run directory under:

```
~/.claude/data/healthcare/clinical-note-extract/
```

The README says to treat that run directory as local working state. It should not be copied to shared storage without explicit instruction, and it should be deleted when the run is done. Absent such an instruction, the coordinator leaves the folder off the team drive and removes it once the run is complete.